A data engineering lead told Claude Code to stay out of the project's credentials, then learned that a helper script run during a session had opened the `.env` file anyway. Her organization's server-managed settings, the central configuration for Claude for Teams and Claude for Enterprise plans, held these permission rules:

```json
{
  "permissions": {
    "deny": [
      "Read(./.env)",
      "Read(./.env.*)",
      "Read(./secrets/**)"
    ]
  }
}
```

This is a known limit of `Read` deny rules. With these rules alone, programs such as scripts and MCP (Model Context Protocol) servers can still open the denied files, so she should not count on them to keep every program out. For the MCP part of the gap, Claude Code offers a managed MCP allowlist, which limits which MCP servers developers can run. The allowlist addresses MCP servers, and scripts remain a separate consideration.